**Q: We write Elixir and plan to skip the SDKs. How does a hand-built request to Claude Models on Google Cloud (Anthropic managed) authenticate, and how does it say which workspace it's for?**

Authenticate with a Google access token sent as a bearer token:

```
Authorization: Bearer <Google access token>
```

The workspace travels in the URL, which you take from the platform's docs page. Because the URL already carries the workspace ID, leave out the `anthropic-workspace-id` header. Leave out `x-api-key` too, as this platform has no API keys.

The rest follows the Claude API: request bodies, streaming, responses, and the `anthropic-version` and `anthropic-beta` headers are the same, and model IDs look like `claude-opus-5-6`, with no prefix and no `@` date separator.